To keep an agent's spending in check without ending its session, create the Claude Managed Agents session with a budget. Such a session pauses instead of overspending. The gate runs before every model request: if the list cost consumed so far has reached the cap, the thread about to make the request is paused. Clients see the session go idle rather than terminate, and the stop reason on that idle status reads `budget_reached`.